The security baseline in the Zoom plugin's Meeting SDK Electron setup guide begins with the rule "Keep SDK secret off client." The rest of the guide is consistent with that rule: a backend endpoint for signing the SDK JWT (JSON Web Token) appears among the prerequisites, and step three of the setup checklist is to implement a secure backend endpoint for JWT generation. The guide is part of the partner-built Zoom plugin in Anthropic's knowledge-work-plugins repository.